A manufacturer's onboarding tool grants a new maintenance plugin to twelve department groups. To finish quickly, it fires all twelve requests in parallel, and a few come back as service errors on every run.

Those requests are installation-setting writes in the Plugins API for Claude Enterprise organizations. An installation setting controls who can use an organization-owned plugin, for the whole organization or for one group, and is set with `POST /v1/organizations/plugins/{plugin_id}/installation_settings/{target}`. When several writes for the same plugin arrive at the same time, some can be answered with `503` and the header `x-should-retry: true`.

The tool should send writes for one plugin one at a time, waiting for each response before starting the next. This advice is separate from the limit of 60 writes per minute, so staying under that number doesn't prevent the errors. A write answered with `503` and `x-should-retry: true` is safe to send again after a second or two.